**Create key**, when absent or disabled on the Claude Console's API keys page, points to two possible causes. Your role might not permit creating a Developer API key, the secret used to call the Claude API. Alternatively, an organization admin might have switched key creation off. "Who can create which key" on the Developer API keys documentation page explains how to find the reason and what to do about it.